**Why does a date suffix change ZDR status?**

A table I saw marks some Claude web tool versions as Zero Data Retention eligible and others not. It's the same tool. What's going on?

The versions work differently inside. `web_search_20250305` and `web_fetch_20250910` are the basic versions, and both are eligible for Zero Data Retention (ZDR). Versions dated `_20260209` and later add dynamic filtering, which relies on code execution behind the scenes. That dependency is why they are not ZDR-eligible by default. Setting `"allowed_callers": ["direct"]` on them disables the filtering and lets you use them with ZDR.

One limit applies to web fetch in any eligible configuration. When Claude retrieves content from a site, that site's publisher might keep whatever parameters were passed in the URL.